**Q: WPF sample for the Zoom Video SDK: does it handle cross-thread UI updates properly? I believe it uses the Dispatcher and freezes its bitmaps.**

Correct on both counts, per the review in the Zoom plugin's "UI Integration Guide for Zoom Video SDK Windows" (Anthropic's knowledge-work-plugins repository). ZoomVideoSDK.WPF earns credit for Dispatcher thread safety through `CheckAccess()` plus `BeginInvoke`, and for calling `BitmapImage.Freeze()` for cross-thread safety. The review also approves of its 30fps frame-rate throttle, its use of `BitmapCacheOption.OnLoad` for proper stream handling, and its window-close cleanup, where `OnClosed` runs `LeaveSession` and `Cleanup`.